**I figured archived sessions in self-hosted Claude Managed Agents get cleaned up automatically after a while. Ours are still there. When do they expire?**

They never expire. The server doesn't delete a session for being old, whether or not it's archived. A session and its history remain in your database until you delete them.

Deleting a session through the API removes both the session and its history from the database. Two details matter if you automate cleanup. First, the server retains the session's ID after the delete. Second, it can refuse the request while the session is running, so your cleanup job should be ready to handle a refusal.